Registering a product for signing in with Claude (beta) requires four values and one agreement. The name displayed during sign-in approval goes in **App name**, and the client type goes in **Authentication mode**. The address where the browser lands after sign-in, in your product or on your connector's authorization server, is the **Redirect URI**. Under **What the app can do**, pick only **Sign in with Claude for individuals**. The agreement is the Linked Identity Terms, accepted for your organization. You reach this form through **Create** on the Claude Console's **OAuth apps** page.